**Setting `clear_tool_inputs`**

Setting `clear_tool_inputs` to `true` widens what the `clear_tool_uses_20250919` strategy removes. With it on, the Claude API clears the tool calls, meaning the tool use parameters, along with the tool results. Without it, the default applies and the results alone are cleared. The option is part of context editing, a beta feature that needs the `context-management-2025-06-27` header.